**New to this. My model has a 1M context window, but I want Claude Code sessions kept to 200K. Is one variable enough?**

Normally, yes. Set `CLAUDE_CODE_DISABLE_1M_CONTEXT=1`, and Claude Code's auto-compaction, which compacts the conversation automatically at a threshold, holds sessions on 1M-context models to a 200K window.

```bash
export CLAUDE_CODE_DISABLE_1M_CONTEXT=1
```

For every model that Claude Code recognizes as having a native 1M window, it enforces the 200K limit on its own. For a model ID it doesn't recognize, it compacts at the window it assumes for that model.

Other configuration can defeat the enforcement, for example a `context-1m` beta that still requests the 1M window. Claude Code then warns that the 200K limit isn't enforced, and setting `CLAUDE_CODE_AUTO_COMPACT_WINDOW=200000` enforces it.